# Pre-launch checklist: cached context plus live lookup

This checklist suits a Claude Messages API application that sends some `search_result` blocks (citable documents with a `source` and `title`) in the user message and lets `claude-opus-5-6` fetch more through a tool.

**1. Confirm the product.** On the Messages API, both deliveries may appear in one conversation, and Claude can cite a pre-fetched result and a tool-returned result in the same reply. Managed Agents is narrower: it accepts search results only in tool results.

**2. Declare the lookup as an ordinary custom tool** and pass it in `tools`:

```json
{
  "name": "search_knowledge_base",
  "description": "Search the company knowledge base for information",
  "input_schema": {
    "type": "object",
    "properties": {"query": {"type": "string", "description": "The search query"}},
    "required": ["query"]
  }
}
```

**3. Audit the citation setting on both code paths.** The code that injects cached results and the code that handles tool calls must agree. Either every result in the request has citations enabled or none does, and a mixture produces an error. An omitted setting counts as disabled.

**4. Rehearse with a written-out conversation.** A single `client.messages.create` call in the Python SDK can carry three messages: the user's result and question, an assistant turn with a `tool_use` block (lead-in text is optional), and a user turn whose `tool_result` holds a second result. The reply to that request can answer from both results and cite both.

**5. Render the reply block by block.** Text drawn from different results arrives in separate text blocks, each with a `citations` array of its own. Headings and lead-ins between them come in uncited blocks, so the renderer has to tolerate blocks that have no citations.